**Where do the deadlines and the client contact history in a `/semester-handoff` memo come from?**

Two other skills in the legal-clinic plugin of Anthropic's claude-for-legal repository supply them. `/deadlines` feeds the memo's pending-deadlines section, and `/client-comms-log` feeds its communications history summary.

The underlying files sit under `~/.claude/plugins/config/claude-for-legal/legal-clinic/`: `deadlines.yaml` for deadlines, and `client-comms/[case-id]/log.md` for each case's communications. According to the memo template, the incoming student's first job is to confirm that the listed deadlines are accurate and owned. The communications part is a three-line summary, and the incoming student reads the full log.